A researcher maintaining a simulation codebase watches her coding assistant hand pieces of work to helper agents. She wonders whether a helper can be picked up again after it finishes, and whether every helper must run on one fixed model.

In Claude Code, Anthropic's agentic coding tool, those helpers are called subagents, and version 2.0.28 answered both questions. From that release, Claude can choose to resume subagents. It can also dynamically choose the model that its subagents use. Both are described as choices Claude is able to make, so they are available to it without happening on every task.

The same release introduced a new subagent, named Plan, for plan mode. It arrived after the Explore subagent, which Claude Code 2.0.17 had introduced for searching a codebase.